**When a Claude model refuses a request, I want a fallback model to take over. I can't find refusal fallback middleware in the Rust SDK. What should I use?**

The Rust SDK (beta) has no such middleware, so use the Claude API's server-side refusal fallbacks, a beta feature. Build the beta version of `MessageCreateParams`, add the beta name, set `fallbacks`, and send through the beta client:

```rust
use anthropic::types::beta::messages::{BetaFallbacksParam, BetaMessageParam, MessageCreateParams};

let params = MessageCreateParams::new("claude-opus-5-6", [BetaMessageParam::user("Hello")], 16000)
    .add_beta("server-side-fallback-2026-07-01")
    .fallbacks(BetaFallbacksParam::Default);
let message = client.beta().messages().create(params).await?;
```

Include the `add_beta()` call, since `.fallbacks()` doesn't add the header. On a platform that lacks server-side fallbacks, retry on the fallback model in your own code.